**I'm new to Claude Managed Agents and I keep seeing both "agent" and "deployment." Aren't those just two words for the same thing?**

They are related but distinct. In the Claude Managed Agents beta, a deployment is a configured instance of an agent. It binds that agent to everything it needs in order to run autonomously: an environment, credentials, initial events and, optionally, a schedule.

Take a deployment named "Daily order report." It points to an agent, names the environment, carries an initial user message such as "Compile yesterday's orders into report.md.", and has a cron schedule for weekday mornings. The schedule is the piece described as optional, so a deployment can exist without one. On the Claude API, a deployment is represented by the `BetaManagedAgentsDeployment` object.